A drone hobbyist company's firmware engineer reads an agent's transcript and finds shell commands and file rewrites that nobody signed off on. No policy had been set, and he expected caution by default.

The agent toolset in Claude Managed Agents (beta) defaults to `always_allow`, so `bash`, `write` and `edit` run every call without approval. Move them to `auto`, where the server evaluates each call. Use `always_ask`, which waits for you, on a tool whose changes outside the sandbox you cannot undo, and on `bash` if you relay end-user text. For `read`, `glob` and `grep`, `always_allow` is recommended, since they read sandbox files and change nothing. In Python, for three of the tools:

```python
tools = [{
    "type": "agent_toolset_20260401",
    "default_config": {"enabled": False, "permission_policy": {"type": "always_ask"}},
    "configs": [
        {"name": "grep", "enabled": True, "permission_policy": {"type": "always_allow"}},
        {"name": "edit", "enabled": True, "permission_policy": {"type": "auto"}},
        {"name": "bash", "enabled": True, "permission_policy": {"type": "auto"}},
    ],
}]
```